A friend texts Tomás, a line cook aiming for kitchen management, a link to a single opening and says it looks perfect for him. Tomás is unsure. He has his own ideas about what he wants next, and he needs a clear verdict on this one role.

The evaluate-role skill in Recruiter BFF, a free job search plugin in the Claude marketplace, handles this case. Its listing says the skill scores one job posting against two things, the user's background and what the user wants, and gives a straight apply-or-skip answer. It is used when the user pastes a job description or a posting link and asks whether to apply. Tomás could paste his friend's link and ask that question. The plugin's listing describes the match score as running from 1 to 5.